**Handing Claude longer work in Claude Desktop (Claude for Government)**

Research, analysis, and document drafting that Claude carries out by itself in Claude Desktop belong to the feature called Cowork. Claude for Government administrators control it with **Cowork in Claude Desktop**, which starts on. Members who lose Cowork are unable to resume the tasks they had there. A member who still sees Cowork after it was disabled may be on a Claude Desktop version older than 1.30096.1, which can display it but will not run its tasks.